**Q: A colleague told me that enabling retention on any Workspace cancels zero data retention for our whole Claude API organization. True?**

Your colleague is mistaken about the scope. When you turn on 30-day data retention for a Workspace in the Claude Console, your organization's zero data retention (ZDR) stops applying to that one Workspace for as long as retention is on. Other Workspaces in the organization aren't affected.

Suppose you enable retention on one Workspace so it can call a Covered Model like Claude Fable 5.1. That Workspace's Inputs, Outputs, and other data are then kept for 30 days by default and may be accessed by Anthropic for safety and security purposes, while a second Workspace left alone remains under ZDR.